**Q: I assumed the first content block of a Claude response is always the answer text. Can my classifier just read that block to get the label?**

That assumption is unsafe, because the reply may be preceded by a thinking block. The classifier in the Claude Cookbook guide "Classification with Claude", which calls Claude Haiku 5.5 through the Python SDK, filters the response by block type:

```python
text = "".join(b.text for b in response.content if b.type == "text")
label = text.split("<category>")[-1].strip()
```

The first line joins only the text blocks from `response`, the result of `client.messages.create`. The second keeps what follows the opening `<category>` tag and strips whitespace. This works because the prompt asks for the label between `<category>` tags and the request sets `stop_sequences=["</category>"]`, which trims the closing tag and leaves `<category>Label`.